**Q: Our corporate proxy has a default policy that ends long connections after a while and caps transfer size. Is that fine for a Claude Enterprise MCP tunnel?**

No. Every HTTP forward proxy that carries the tunnel stack's connections to Anthropic must set no time limit and no size limit on the connection. The rule applies whether or not the proxy intercepts TLS.

The forward proxy here is your network's outbound proxy, which the stack's setup component and tunnel client can connect through. It is separate from `mcp-proxy`, the stack's own proxy. Ask your network team to apply the required forward proxy settings, and tell them explicitly that the default timeout and the size cap can't apply to these connections.